The Preserved thinking page is the governing reference for which conversation history edits are valid on the Claude API. Client-side prune recipes, which trim history in the application's own code, appear in Anthropic's cost guide and in the cookbook, but those recipes do not account for what that page specifies. On the question of whether a history edit is valid, Preserved thinking decides.